Marisol maintains a research agent for a news desk. Her prompt contains a paragraph asking Claude never to use one particular browsing action, and she would rather that action were not on the menu at all.

The browser toolset of the Claude Messages API, declared in `tools` with `type: "browser_toolset_20260801"`, handles this through `configs`, an object of overrides keyed by member name. Members are the individual parts of the browser tool family, such as `hover` or `file_upload`. A member's `enabled` setting, an optional boolean or null, decides whether it is offered to the model. When `enabled` resolves to false, that member is withheld from the schema the model is served.

The default for `enabled` is set member by member, so she should not assume that every browser member starts out switched on. Setting the value explicitly makes her intent unambiguous.